**I like automatic prompt caching because I don't have to mark breakpoints by hand. Will that work for Claude Fable 5.2 through Amazon Bedrock?**

It won't. Automatic caching is the mode where you set `cache_control` once at the top level of the request. On Bedrock's `bedrock-runtime` endpoint, that top-level field returns a 400 error. Since `bedrock-runtime` is the only Bedrock endpoint serving Claude Fable 5.2 and Claude Mythos 5.2, you can't sidestep the error by switching to another Bedrock endpoint.

Use explicit cache breakpoints for these models on Bedrock. Automatic caching is listed as GA for Bedrock overall, which is easy to misread: that listing comes with this exception for `bedrock-runtime`.